Personal Finance, in beta for Claude Pro, Max and Ultra plans in the US, may not list a bank that you just linked. Wait a minute or two, then open Personal Finance again. A bank that is still absent from your linked accounts was not saved by Claude, so link it again. On the second attempt, finish within 10 minutes, don't close Plaid (the network Claude uses to connect to banks) yourself, and return to Claude right away.